**If the server accepts my archive while workflows are open, can I still find out how they ended? What about delete?**

With an archive, yes. In Claude Managed Agents (beta), an accepted archive ends every dynamic workflow run still open with `result.type: "stopped"`. The closing events exist but aren't pushed to the stream: each run's `workflow_run.status_ended`, plus the `phase_ended` of any phase that was still open, have to be read by listing the session's events.

With a delete, no. Once a delete is accepted, no `workflow_run` event reports that the session's runs ended. If your records need a final state for each run, get the runs to end before deleting, by asking the agent to stop them or waiting for their `workflow_run.status_ended` events.